**Telling a finished async listing from a broken one in Java**

When items stop arriving from an asynchronous listing of Claude API message batches, either the list ended or something failed. The Anthropic Java SDK distinguishes these cases when the subscriber is an object with two callbacks, one per item and one at the end. The final callback carries an `Optional<Throwable>` that is filled on failure and empty on normal completion. That object is an `AsyncStreamResponse.Handler`.

```java
client.async().messages().batches().list().thenAccept(page ->
    page.autoPager().subscribe(new AsyncStreamResponse.Handler<>() {
        @Override
        public void onNext(MessageBatch batch) {
            System.out.println(batch);
        }

        @Override
        public void onComplete(Optional<Throwable> error) {
            System.out.println(error.isPresent() ? "Listing failed" : "Listing done");
        }
    }));
```